A single agent, subagents and a dynamic workflow in the Claude Agent SDK each leave a different thing that can be repeated. For a single agent, the repeatable part is the prompt. For subagents, the workers that a lead agent spawns, it is the worker definitions. For a dynamic workflow, a script that the Claude Code runtime executes, it is the orchestration itself. Dynamic workflows need Claude Code v2.1.154 or later, bundled in `claude-agent-sdk` 0.2.90 and up.